Four extra repetitions per task is the suggested starting point when an eval comparison might be noise. The rerun covers tasks whose score shifted in only one rep, plus tasks that took a different route although the change should not have touched them. To size each side, the old system and the new, Claude runs the estimating script on those task ids:

```text
estimate.py <flow dir> <variant> --only <ids> --reps 4
```

The procedure comes from the `single-agent-loop` skill in Anthropic's single-agent-loop-kit repository, which moves multi-agent systems toward one agent loop.